**Q: I avoided `prompt-audit` because I heard it always makes billed Claude API calls. Is that right?**

Not always. The `prompt-audit` subcommand of the `/claude-api` skill does include billed checks, and it can produce a full report and a diff. Its pattern tables, which identify dated, repeated or contradictory instructions, can also be applied to a prompt just by reading it.

That read-only use is how `/claude-api latency-optimize` draws on it when you ask whether your prompt can be shorter or cleaner. It runs none of the billed checks, asks you nothing, and skips the full report and diff. You get brief findings instead: where the issue is, which pattern it matches, and the suggested edit. Each edit remains a proposal until quality and timing have been measured.